Three different URLs, three "not found" responses. A developer at a museum audio-guide company is testing a script that should fetch Anthropic's signed history of access events, and he has begun regenerating keys and rechecking paths for typos.

The response may be expected. On Claude Platform, an organization's transparency log (the beta, append-only record of Access Transparency events, read through the Compliance API) does not come into existence at the moment Access Transparency is enabled. It is created when the first Access Transparency event is recorded for the organization after enablement. Before that point, every transparency log endpoint returns `404`.

If no such event has been recorded yet for his organization, there is no log to read. His script can report "log not created yet" while it has never seen a checkpoint, and try again on its next scheduled run.